**`block.type` tells answer from thinking**

`block.type` identifies what each content block in a Claude Messages API response holds. When thinking (Claude's reasoning before the answer) is in use, checking it is necessary, because the first block is not always the answer. In the Python SDK, with `response` returned by `client.messages.create`, blocks of type `"text"` carry the reply:

```python
for block in response.content:
    if block.type == "text":
        print(block.text)
```